A retailer's inventory assistant runs on self-hosted Claude Managed Agents in Google Kubernetes Engine (GKE), and store staff use it heavily during opening hours. The platform team must upgrade the cluster and is deciding when. Their draft plan is to upgrade GKE on Monday morning and handle the follow-up work later in the week.

That plan leaves a long period of risk. The follow-up work is the move from the Agent Sandbox add-on's `v1alpha1` API to `v1beta1`. Sandboxes can stop working from the cluster upgrade until that move ends. Each session gets its own sandbox pod, where a worker runs the agent's shell and file tools, so those tools depend on working sandboxes.

Two precautions apply. The team first rehearses the move on a staging cluster. Then it performs the real move while few sessions are running, which for this retailer means after the stores close.